**Q: Tasks in the Claude Cookbook tool evaluation sample take 20 to 30 seconds. So the calculator tool must be slow, right?**

The calculator was not the slow part. In the sample report of the "Tool evaluation" notebook (September 10, 2025, Python, model set to `claude-sonnet-4-6`), individual `calculator` calls took about 0.0001 seconds each; one was logged as `9.560585021972656e-05`. Whole tasks took far longer: 18.64s for the compound interest task with 6 calls, and 31.06s for the projectile task with 12 calls. Even 12 calls at that speed add up to roughly a thousandth of a second. The report shows both measures, the per-call `durations` list under Tool Calls and the task's overall Duration, so you can tell tool execution time apart from total task time.